# Porting a Python memory prototype to Go: what carries over

A team prototypes an account assistant in Python with Claude's memory tool, which lets Claude save files under `/memories` and read them in later conversations. The prototype is short:

```python
import anthropic
from anthropic.tools import BetaLocalFilesystemMemoryTool

client = anthropic.Anthropic()
memory = BetaLocalFilesystemMemoryTool(base_path="./memory")

runner = client.beta.messages.tool_runner(
    model="claude-opus-5-6",
    max_tokens=1024,
    messages=[
        {"role": "user", "content": "Remember that invoices go out on Mondays."}
    ],
    tools=[memory],
)

final_message = runner.until_done()
print(final_message.content)
```

The production service is written in Go, and three things in that script have to be rebuilt there.

**The storage class.** `BetaLocalFilesystemMemoryTool` ships with the Python and TypeScript SDKs. It stores memory on the local filesystem and creates the memory root directory ahead of Claude's first call. The Go service supplies its own storage.

**The loop.** The Go SDK, like the Ruby SDK, has no memory helper, so the service runs the tool-use loop itself:

1. Send the conversation and read Claude's reply.
2. When the reply ends with a `tool_use` block requesting a memory operation, run the operation.
3. Put the outcome in a `tool_result` block and send the conversation back.

A PHP port would differ here, because PHP wraps the handler closure in the SDK's generic `BetaRunnableTool`.

**The command routing.** The Go example shows the pattern: read the `command` field from the `tool_use` block's `input` and branch on it. That example, like the PHP and Ruby ones, uses an in-memory demonstration store with no path validation. The team replaces the store with real storage and adds the validation before shipping.